Rafael is writing a pronunciation trainer for language learners, served from a Model Context Protocol (MCP) server and shown in the chat. It has to record the learner's voice and fetch sample audio from his media domain, and he needs to know how an embedded page asks for either.

For an MCP App, an interactive HTML interface returned by an MCP server, both requests belong in the UI resource's `_meta.ui` object. Web hosts typically render the app's HTML in a sandboxed iframe within the conversation, which restricts its access to the parent page. The `permissions` entry requests additional capabilities, such as the microphone or camera, so Rafael asks for the microphone there. The `csp` entry controls which external origins the app can load resources from, so his media domain goes in it. The host controls which capabilities the app can access.